A block entry in a workspace's Claude Tag Bundle refuses matching requests at its own level, but it does not guarantee that the host is blocked in every Slack channel. Suppose it blocks `api.example.com`. A channel can still reach that host when a Bundle attached to the channel allows it. In Anthropic-hosted environments, Agent Proxy checks channel Bundles before workspace Bundles and stops at the first level with a match. Block and allow entries are domain entries in the Claude Tag API, which is in beta for Claude Enterprise organizations only.